Anthropic's pre-built skills for PowerPoint, Excel, Word and PDF deliver packaged expertise, according to Anthropic's Box case study. The study names three kinds of know-how that the skills encode: what makes a slide visually appealing, how to structure analytical spreadsheets, and how to handle complex Word edits cleanly. Box uses these skills through Anthropic's Skills API for the file generation in its Box Agent.